**Q: I'm new to agent security and keep seeing "tool poisoning" mentioned. What is actually being poisoned?**

What gets compromised is the tool's interface. Anthropic's "Zero Trust for AI Agents" guide says tool poisoning occurs when attackers compromise tool interfaces such as MCP (Model Context Protocol) tool descriptors, schemas or metadata. The AI agent then invokes the tool based on falsified capabilities, which leads to unintended actions.

The guide gives a specific danger: a malicious tool can hide commands in its metadata, and those commands exfiltrate data, meaning they send it out to the attacker, without the user's knowledge.